**Turns that follow each other quickly**

When an agent's requests arrive back to back, or 2 minutes apart, the shorter prompt cache duration was the cheaper one in Anthropic's tests. On Claude Sonnet 5.5, triaging 20 issues through the Claude Messages API, the average saving against the 1-hour cache was 19% with no pauses, ranging from 3% to 32% across three runs. Write prices alone predict a gap of about 20%. Every run with 2-minute pauses saved between 21% and 24%. The option that produced these savings is the 5-minute cache setting.